**Detecting a budget pause without missing cases**

A monitor that scans only thread events for `budget_reached` can overlook a paused Claude Managed Agents session (beta). The gap arises when a thread finishes its turn with the very request that takes spending past the cap: that thread's `session.thread_status_idle` event carries `end_turn`, although the session as a whole has stopped at its budget and reports `budget_reached`. The dependable signal is the `stop_reason` on the session itself.